A bakery owner has settled on a new head baker and wants the offer letter delivered through DocuSign. He can't remember whether he is still signed in on the shop's computer, and he wonders what happens if he isn't.

The job-post-builder skill in Anthropic's small-business plugin covers this case in its reference file `gotchas.md`. The file tells Claude not to open `https://app.docusign.com` and immediately try to upload the offer letter. Claude is to check for a login screen immediately after navigating to DocuSign. If a login prompt appears, the instructions have three steps: pause, ask the user to log in, and wait for confirmation before continuing.

For the owner, that means signing in himself when asked and then confirming that he has done so. The file's reason for the check is that DocuSign redirects unauthenticated sessions silently, which would otherwise break the flow without a clear error.